`x-amz-security-token` is the header that carries the AWS session token in the curl example for Create External Key on Claude Platform on AWS. Create External Key is the beta Claude API endpoint `POST /v1/organizations/external_keys`. The header's value comes from the `AWS_SESSION_TOKEN` environment variable. It is sent in addition to the access key ID and secret access key, which curl receives through `--user` and uses for SigV4 signing.

```bash
--user "$AWS_ACCESS_KEY_ID:$AWS_SECRET_ACCESS_KEY" \
-H "x-amz-security-token: $AWS_SESSION_TOKEN"
```